A developer labeling app store reviews as positive, negative or neutral plans a tiny output limit for each request in her bulk job. Her reasoning is that one word takes only a few tokens.

On Claude Haiku 5.5 (`claude-haiku-5-5`) that arithmetic leaves something out. The model thinks by default, and its thinking counts toward `max_tokens`, the per-request token limit. The limit has to cover the thinking as well as the word. A request in the Message Batches API, Claude's asynchronous bulk processing, therefore sets `max_tokens=1024` even for this small task. In the Anthropic Python SDK:

```python
Request(
    custom_id="classify-0",
    params=MessageCreateParamsNonStreaming(
        model="claude-haiku-5-5",
        max_tokens=1024,
        output_config={"effort": "low"},
        messages=[{
            "role": "user",
            "content": f"Classify as positive/negative/neutral (one word): {text}"
        }]
    )
)
```

The prompt is what asks for a single word. The 1024 tokens leave Claude Haiku 5.5 room to think before giving it.